# Worked example: building a feature in an isolated worktree with Claude Code

Suppose that you ask Claude Code to add CSV export to a reporting project and to keep the work in a separate git worktree. One possible path through the built-in tools follows.

1. **Clarify.** The request doesn't say whether the export covers all rows or only filtered ones. `AskUserQuestion` lets Claude put this to you as a multiple-choice question. By default the question stays open until you answer it.
2. **Plan.** `EnterPlanMode` has Claude design an approach before coding, either in plan mode or in a sidebar. When the design is ready, `ExitPlanMode` presents the plan for your approval and leaves plan mode.
3. **Isolate.** `EnterWorktree` creates an isolated git worktree and switches into it. If you already had a worktree for this feature, the same tool could switch into that one.
4. **Build.** `Edit` makes targeted changes to the specific source files, and `NotebookEdit` updates the cells of the project's Jupyter notebook. `Bash` runs shell commands such as the test suite in your environment. Where the `PowerShell` tool is available, it runs PowerShell commands natively.
5. **Leave.** `ExitWorktree` ends the worktree session, either keeps or removes the worktree, and returns to the original directory.

Step 5 includes a safeguard with conditions. In Manual mode on v2.1.327 or later, `ExitWorktree` asks before removing a worktree that holds unpushed commits or files that `git status` lists. A subagent that already runs in its own working directory, such as one with `isolation: worktree`, doesn't have `ExitWorktree`.